An IT administrator named Farid is trying a third-party Claude Code plugin whose bundled server won't start. He has rechecked his own settings twice and found nothing wrong.

The wording of the error shows where the fault lies. For a plugin's MCP server, the **Errors** tab in `/plugin` shows `Invalid MCP server config for "<server>": <error>`. Two errors put the fault in the plugin's own configuration:

```text
has an invalid MCP url
headersHelper for MCP server '<server>' references ${user_config.*}
```

Whoever owns the plugin fixes the `url` or the `headersHelper` in the plugin's MCP configuration. Farid didn't write this plugin, so his step is to report the error to the plugin's author. Had it been his own plugin, he would correct the field himself.